# Diagnostic guide: what a failed OEE check points to

The `daily-production-report` skill in Claude for Manufacturing keeps its OEE rules in `reference/oee.md`, where OEE is defined as Availability × Performance × Quality. Three of the file's pre-report checks come with a diagnosis attached. The questions below match each symptom to the cause that the file gives for it.

**Is the composite OEE below 0% or above 100%?**
The fault lies in a component. The composite follows from availability, performance and quality, so a result out of range means that one of the three is wrong.

**Is run time longer than planned production time?**
Planned production time is scheduled shift hours minus whatever the plant excludes, such as planned maintenance windows, breaks and scheduled changeovers. When run time overshoots it, the file says the explanation is usually unscheduled overtime, meaning hours that the machine ran without being scheduled. Claude is told to report the overshoot. This check bears on availability:

```
Availability = run time / planned production time
```

**Does total count differ from good plus scrap plus rework?**
Two data sources disagree, and the skill has Claude report the discrepancy. Total count feeds two of the three components, so a mismatch touches both of these formulas:

```
Performance = (ideal cycle time × total count) / run time
Quality = good count / total count
```

The first symptom directs attention to the components, the second to the schedule, and the third to the data sources that supplied the counts.